**The `hasNextPage()` / `nextPage()` loop in the Anthropic Java SDK**

`hasNextPage()` reports whether another page of Claude API results follows the current one, and `nextPage()` requests that page and returns it. Combined with `items()`, which holds the current page's entries, they make up manual pagination in the Anthropic Java SDK. The usual shape is a `while (true)` loop that processes the items, breaks when no page remains, and otherwise reassigns the `page` variable.

```java
BatchListPage page = client.messages().batches().list();
while (true) {
    for (MessageBatch batch : page.items()) {
        System.out.println(batch);
    }

    if (!page.hasNextPage()) {
        break;
    }

    page = page.nextPage();
}
```